**CA registration endpoint for an MCP tunnel**

CA registration attaches a certificate authority (CA) certificate to an MCP tunnel on Claude Platform (research preview) through the Tunnels REST API:

```
POST /v1/tunnels/{tunnel_id}/certificates
```

The upload is a single PEM-encoded certificate no larger than 8 kB. A tunnel holds at most two active CA certificates at a time. That allowance for a second one is what permits zero-downtime rotation.